Fatima, a capacity planner, is deciding how many requests each developer's key may send through the company relay for Claude Code. Her spreadsheet assumes that a request which fails once is finished and never comes back.

That assumption leaves something out. Claude Code automatically retries temporary `429` responses and other transient failures, so a failed request can reach the server again under the same key. On an LLM gateway, the server that forwards Claude Code requests to a model provider, per-key rate limits should be sized with these automatic retries taken into account.

Fatima adds room for retries to each key's limit. To see the traffic that a developer really produces, she can read the gateway's logs, where the credential identifies the developer and the `x-claude-code-session-id` header groups requests by session.